**Need an example: allow two GitHub plugin marketplaces in Claude Code, one locked to a release, plus a hosted JSON file.**

Put this in `managed-settings.json`, since the `strictKnownMarketplaces` allowlist is a managed-only setting:

```json
{
  "strictKnownMarketplaces": [
    { "source": "github", "repo": "acme-corp/approved-plugins" },
    { "source": "github", "repo": "acme-corp/security-tools", "ref": "v2.0" },
    { "source": "url", "url": "https://plugins.example.com/marketplace.json" }
  ]
}
```

The first entry allows a GitHub repository, the second allows another one pinned to the `v2.0` ref, and the third allows a hosted `marketplace.json` URL. Claude Code then limits marketplace adds and plugin installs, updates, refreshes and auto-updates to these sources. The list only permits them and doesn't register them for users.